# Product spec: the "Invite a colleague" form in an internal Claude Enterprise portal

The form sits in front of the Admin API endpoint `POST /v1/organizations/invites`. Its controls mirror what that API permits for a Claude Enterprise organization.

**Role selector.** Offer two options, `user` and `managed`. The API assigns no other roles, whether at invite creation or in a later role update. The backend key needs `write:members`, and it also needs `write:rbac_groups` before `managed` can be offered.

**Seat tier selector.** Do not build one. The endpoint takes no seat or tier parameter. On a plan with a finite pool of purchased seats, the seat is assigned automatically from the lowest tier that still has availability.

**Confirmation text.** Tell the sender that an invitation email goes out and that, on such a plan, the invite occupies a seat while it is pending.

**No-seat state.** With no free seat, creation fails with a 400 error and nothing is purchased. The message should list what returns a seat to the pool: withdrawing an invite, letting one expire, or removing a member.

**Status column.**

| Status | Meaning | Buttons |
| --- | --- | --- |
| `pending` | Sent and awaiting the recipient | Withdraw, Replace |
| `accepted` | The recipient accepted and is now a member | None |
| `expired` | The `expires_at` time passed first | None |

Show `expires_at` as read-only text, because the server assigns it.

**Replace instead of Edit.** A pending invite's email address or role is changed by withdrawing the invite and creating another. The Replace button calls `DELETE /v1/organizations/invites/{invite_id}` and then submits the corrected form. Only a `pending` invite can be withdrawn, so both buttons are hidden in the other two states.